The `input_examples` array on a Claude API tool definition has a token cost, because every sample input it shows Claude is added to the request's prompt tokens. The size depends on the example's shape. One with a few flat values adds about 100 tokens, and one with nested objects adds about 200. This flat example falls in the first group:

```json
{"location": "San Francisco, CA", "unit": "fahrenheit"}
```